**Q: I figured that with customer-managed keys, or with zero data retention, uploads would skip our security server or follow some different flow. Should I plan for that?**

No separate plan is needed. File checks, the beta Inference hooks feature for Claude Enterprise organizations, work the same way with either arrangement. Zero data retention doesn't change how they work, and neither do customer-managed keys.

For a covered upload on claude.ai, Anthropic still sends your AI security server a file frame, the request that holds the file's metadata and sensitivity labels, plus its content only if **Send file content** is on. Your server still allows or denies the upload before the file is stored or reaches Claude.